A logistics startup runs its route-summary service on Cloud Run, and a developer has been pasting a long-lived Claude API secret into each deployment. She wants the service to prove who it is with its Google identity instead.

Workload Identity Federation (WIF) on Claude Platform lets a workload trade a Google-signed identity token for a short-lived Claude API access token. Setup starts in the Claude Console: open the Workload identity page at `platform.claude.com/keys/workload-identity`, click **Connect workload**, and choose the **Google Cloud** tile. The wizard then registers the federation issuer (Google, which signs the tokens), creates an Anthropic service account, and creates the federation rule that matches token claims to that account. The same values can be sent to the Admin API instead of typed into the wizard. Claude Models on Google Cloud (Anthropic managed) does not need this setup.